**Q: Worst mistake in inventory planning, according to Anthropic's inventory-planner skill?**

Counting a stockout as zero demand. A stockout is a period when an item has run out and cannot be sold. The gotchas reference of the inventory-planner skill, in Anthropic's small-business plugin, calls this "the most damaging error in the whole skill" and says it is self-reinforcing.

The loop runs in four steps. The item ran out because it sells. The days with zero sales then drag down its velocity, meaning the units sold per day. A lower velocity makes the next order smaller, and the smaller order runs out sooner. After that the cycle repeats.